`MobileRTC.shared()` provides the two calls that the Zoom plugin's SDK logs reference uses for native crash debugging on iOS. `setEnableCrashReport(true)` enables crash reporting, and `getLogPath()` returns where the Zoom SDK logs are, which the Swift example then prints. The Zoom plugin belongs to Anthropic's knowledge-work-plugins repository.

```swift
// Enable crash reporting
MobileRTC.shared().setEnableCrashReport(true)

// Get logs
let logPath = MobileRTC.shared().getLogPath()
print("Logs at: \(logPath)")
```